**Q: If an employee's pay rate is different from last period, isn't it safest for Claude to use whatever the record says now?**

Not according to the payroll-prep skill in Anthropic's Small Business plugin, which lists silently accepting a rate change as a mistake. A rate that moved is either a raise the owner gave or a data error, and the skill says both are common. It adds that pay corrections are "miserable to unwind." Claude is told to show the new rate, the previous rate and the dollar difference, then ask which it is:

```
Luis reads USD 32.00 this period, USD 29.50 last. That is USD 100 a week.
Raise, or a bad entry?
```